Suppose an owner asks for emails to all 12 prospects, and 3 of them have only a phone number. Writing all 12 would leave 3 drafts with nowhere to go, and making up or pattern-guessing addresses to fill the gap is the way a sending domain ends up flagged. Claude is therefore told not to draft email for those 3 and not to guess their addresses. The rule comes from the gotchas file of outreach-composer, a skill in the Small Business plugin by Anthropic.